**I assumed a dynamic workflow only runs when a user asks for one, so cost should be predictable. True on self-hosted Claude Managed Agents 0.20.0?**

No. An agent whose `multiagent` type is `multiagent_20261001` can start a workflow run without being asked, and a single run can start up to 1,000 agents. Dynamic workflows are also on by default in 0.20.0, so this applies after an upgrade from 0.18.0 unless you turn them off.

If you leave workflows on, limit what a run spends. If you'd rather hold off, set `workflows.enabled` to `false`. That choice also protects rollback: after the first workflow run, you can roll back only by restoring a backup, which loses later writes.